`customize`, a skill in the Product Legal plugin on the Claude marketplace, provides guided customization of the user's product counsel practice profile. It lets the user change one thing without re-running the whole cold-start interview, the step in which the plugin connects to the launch tracker, reads past reviews and learns the user's risk calibration. Risk calibration and escalation contacts are among the items it can adjust.